Silence in the conversation of a Claude Code project (public beta on Pro, Max, Ultra, Team, and Enterprise plans) rarely means a running task has stopped. Individual steps aren't posted there, and new cloud threads need a moment to provision their cloud environment before Claude starts and the first update arrives. One thing that does need you is a pending permission prompt. To check on progress or respond to such a prompt, open the thread itself.